**Q: Empty `workspace_ids` on an old federation rule. Why?**

That can happen with older rules. In the Anthropic Terraform provider's `anthropic_federation_rules` data source, `workspace_ids` is a List of String holding the tagged IDs of the workspaces a federation rule is enabled for. It may be empty for older rules that carry only the legacy `workspace_id` binding, so an empty list alone does not show that the rule has no workspace.

Check `applies_to_all_workspaces` on the same item as well. When that Boolean is true, the rule is enabled for every workspace in the organization and `workspace_ids` is ignored at token exchange time, even though the list may still contain IDs.